**Q: I understand that even with every section generated, the clinical-trial-protocol skill still labels the protocol a draft. Correct? And where does the enrollment number come from?**

Correct. In the example protocol metadata from Step 4 of Anthropic's clinical-trial-protocol skill (anthropics/healthcare repository), the notes include "DRAFT for planning purposes" and list biostatistician review, clinical expert review, IRB approval and FDA feedback as still required. The enrollment figure is taken from the sample size calculation's `adjusted_n_total`. The regulatory pathway is either IDE (Investigational Device Exemption) or IND (Investigational New Drug). The two fields appear in the example as:

```json
"enrollment_target": "[from sample size calculation: adjusted_n_total]",
"regulatory_pathway": "[IDE or IND]"
```